`stream_events`, called in Ruby as `client.beta.sessions.events.stream_events(session.id)`, opens the event stream of a Claude Managed Agents session. The stream delivers only the events that occur after it opens, so anything the session emitted earlier does not arrive through it. That limit sets the order of calls: open the stream, and only then send the user message with `send_`. This ordering is called stream-first.

```ruby
stream = client.beta.sessions.events.stream_events(session.id)

client.beta.sessions.events.send_(
  session.id,
  events: [{
    type: "user.message",
    content: [{type: "text", text: "Summarize the repo README"}]
  }]
)
```